**`compaction_control` can compact more than once per run**

`compaction_control`, the SDK-based compaction parameter of `client.beta.messages.tool_runner` in the Anthropic Python SDK (0.74.1 or later), can fire repeatedly within one run. Each compaction replaces the history with a summary, and new tool calls and results then build the context up again. With `context_token_threshold` at 5,000, the Claude Cookbook tutorial of November 24, 2025 showed input rising from 1,774 tokens on turn 17 to 4,914 tokens on turn 24, and a second compaction followed. For Opus 4.6, server-side compaction is recommended.